Non-goals, the items a spec explicitly places out of scope, help stop a project from expanding while it is being built, and for that reason they can be ranked as equal in importance to goals. That ranking is the position of the write-spec skill in Anthropic's product-management plugin. Among its measures against scope creep, the skill calls for explicit non-goals in every spec and a clear separation between "v1" and "v2".